`claude plugin marketplace add` is the Claude Code command for adding a plugin marketplace, and it records the marketplace in two places. It writes an entry to `extraKnownMarketplaces` in your user settings, the key that declares which marketplaces should exist. It also writes the marketplace to disk, where Claude Code keeps what it has fetched under `~/.claude/plugins/`. After the command runs, the marketplace is both declared and present on disk.